Embedding a meeting and building a custom video experience lead to different skills in the partner-built Zoom plugin for Claude. A query about embedded meetings is routed to `zoom-meeting-sdk`, whereas one about a custom video experience is routed to `zoom-video-sdk`. The routing follows classification in `zoom-general`, the plugin's triage skill, as set out in the reference "Interview Answer: Routing with zoom-general" in the anthropics/knowledge-work-plugins GitHub repository.